**Four decades of council minutes and one question**

A local-history website holds nine hundred scanned sets of town council minutes, and its developer wants every decision about the harbor pulled into one timeline. Pasting the files into a chat batch by batch has taken days, and the partial timelines still need merging by hand.

Dynamic workflows, part of the Claude Managed Agents beta, exist for tasks too large for one conversation, such as a review of hundreds of documents. With the feature turned on, the developer describes the work to the session's agent. The agent then writes a workflow, which is a program. That program runs other agents, collects what each one returns, and combines the results. The developer supplies the description of the harbor timeline and does not write the program. The server executes it in the background as a workflow run.